**Building evidence that lives outside Anthropic's systems**

A dated copy of a signed checkpoint, held in your own storage, records what the Access Transparency transparency log (beta) committed to on that day. Collect one daily, for instance. Whenever you present it again, the current log has to prove that it extends your copy, or the check fails. In Anthropic's verifier `axt-verify`, `--save FILE` produces the verbatim copy and `--from FILE` presents it. Once the copy's signing key has been retired, present it with `--from-trusted`.